The Session tab of the Inspector, the resizable side panel in the Claude Console session viewer, summarizes a Claude Managed Agents (beta) session. It holds the session's details and metadata, its cumulative cost over time, and, when a budget is set, spend against that budget. Four more tabs share the panel: Events, Tools, Resources, and Threads. The viewer is available only to Developers and Admins.